**Setting up the publishing tool on Windows**

Dmitri writes warehouse software on a Windows PC and wants to list his inventory server for the Model Context Protocol (MCP). The install instructions a colleague sent him were for a Mac, so he needs the Windows version.

`mcp-publisher`, the official CLI for the MCP Registry (currently in preview), ships as a pre-built Windows binary for `arm64` and `amd64`. This PowerShell line detects the architecture, downloads `mcp-publisher_windows_$arch.tar.gz` from the latest release with `Invoke-WebRequest`, extracts the executable and deletes the archive:

```powershell
$arch = if ([System.Runtime.InteropServices.RuntimeInformation]::ProcessArchitecture -eq "Arm64") { "arm64" } else { "amd64" }; Invoke-WebRequest -Uri "https://github.com/modelcontextprotocol/registry/releases/latest/download/mcp-publisher_windows_$arch.tar.gz" -OutFile "mcp-publisher.tar.gz"; tar xf mcp-publisher.tar.gz mcp-publisher.exe; rm mcp-publisher.tar.gz
```

One step remains manual: Dmitri has to move `mcp-publisher.exe` to a directory in his PATH. After that, `mcp-publisher --help` confirms that the tool is installed correctly.